The code execution tool in the Claude API normally returns its results within the same request, but it behaves differently when Claude calls one of your client tools alongside it. Client tools are the ones whose output you send back in `tool_result` blocks. In that case the API returns the code execution call without its result. After you send back the `tool_result` blocks for your client tools, the result arrives in a later response.